Oscar started signing up for Claude, got pulled away to deal with a delivery at his bike shop, and came back later to type in the code from his texts. It didn't work. He now has two messages with different codes and isn't sure which one to use.

The codes that Claude texts for phone verification are temporary, so Oscar should make sure he enters the most recent one he received. If that code isn't working either, he can click "Try again," which restarts the verification and sends a new code to his phone. Because the new code is temporary as well, he should type it on the Claude verification screen as soon as it arrives.